**The `period` parameter of Set Spend Limit**

`period` is an optional body parameter of the Claude API's beta Set Spend Limit method (`POST /v1/organizations/spend_limits`). It names the time window of the cap and accepts three values: `"daily"`, `"weekly"`, and `"monthly"`. The `organization` and `workspace` limits set by a Claude Console organization, an early access preview, are monthly.

```json
{
  "amount": "50000",
  "scope": {"type": "user", "user_id": "user_01WxYzAbCdEfGhJkMnPqRsTu"},
  "period": "weekly"
}
```